When Anthropic sends an alert, how quickly must a company act? It may have agreed to respond within 48 hours and to report back within 7 days, which are two separate commitments with separate lengths. A company can be asked to confirm both in the Verification Portal ahead of accepting terms, because they belong to the program requirements of Enterprise Frontier Safeguards, the Claude Platform beta also called EFS.